Hundreds of trading cards arrive at a collectibles shop each week, and each needs a short blurb. The shop's developer would like to hand Claude the whole pile as one submission, with her own label on every item.

Batch processing covers this. The Anthropic Python SDK puts it under `client.messages.batches`, and `create()` submits a Message Batch from a `requests` list. Each item has a `custom_id`, an identifier such as `"my-first-request"`, and a `params` object. The `params` are the same request parameters that the standard Messages API takes, such as `model`, `max_tokens` and `messages`.

```python
client.messages.batches.create(
    requests=[
        {
            "custom_id": "card-001",
            "params": {
                "model": "claude-opus-5-6",
                "max_tokens": 1024,
                "messages": [{"role": "user", "content": "Blurb for a rookie pitcher card"}],
            },
        },
        {
            "custom_id": "card-002",
            "params": {
                "model": "claude-opus-5-6",
                "max_tokens": 1024,
                "messages": [{"role": "user", "content": "Blurb for a foil dragon card"}],
            },
        },
    ]
)
```